Amara's team reaches Claude Code through Bedrock, while her freelance friend has a subscription with telemetry turned off. Both have heard that conversations left sitting can be summarized automatically, and both ask whether that applies to their setups.

The feature is idle compaction, which summarizes a conversation that has been left idle. Claude Code version 2.1.314 changed it to run in more setups. It now also runs for subscribers with telemetry turned off, which covers Amara's friend. It also runs on Bedrock, Vertex, Foundry and LLM gateways, with one condition: the one-hour prompt cache must be on. For Amara's team, the thing to check is therefore whether the one-hour prompt cache is on. A team on Vertex, Foundry or an LLM gateway faces the same condition.